**A summarizing agent that has no need for the web**

An agent whose job is condensing text can have both web tools turned off. In a Managed Agents file for the Anthropic CLI's `ant apply` (`ant` 2.18.0 or newer), that is done with `enabled: false` for `web_fetch` and for `web_search`, listed under `configs` of the `agent_toolset_20260401` entry. The rest of the frontmatter is a name and a model, and the system prompt is plain Markdown underneath.

```markdown
---
# agents/summarizer.md
name: Summarizer
model: claude-sonnet-5-6
tools: [{type: agent_toolset_20260401, default_config: {permission_policy: {type: auto}}, configs: [{name: web_fetch, enabled: false}, {name: web_search, enabled: false}]}]
---

You are a helpful assistant that writes concise summaries.
```